A developer who runs Claude Code in `acceptEdits` or `bypassPermissions` mode may still want a confirmation before `git push`. A rule string such as `Bash(git push *)` in the right array forces that prompt, although `dontAsk` mode turns the prompt into a denial. The confirmation isn't guaranteed: a `PermissionRequest` hook or a mod can let the tool use through, and sandboxed commands under sandbox auto-allow can bypass an ask rule that is just `Bash`. The array is `permissions.ask`, which user, project, local and managed settings files all accept.